**Q: What happens to my thinking budget setting when I go from Claude Sonnet 4.6 to Claude Sonnet 5.6? I tuned it for weeks, along with `temperature`.**

A: Both have to go. On Claude Sonnet 5.6, thinking budgets and sampling parameters return errors. Replace the budget with an effort level, set through `output_config.effort` in the Messages API, and delete `temperature` and any other sampling parameter from your requests:

```json
{
  "model": "claude-sonnet-5-6",
  "output_config": {"effort": "medium"}
}
```

There are five effort levels, and `medium` is the default on Claude Sonnet 5.6. Start there, or at `low` for code that ran without thinking. These two migration steps apply to code coming from Claude Sonnet 4.6, Sonnet 4.5, Sonnet 4, or Claude Haiku 4.5.